Whether a feature needs a Privacy Impact Assessment depends both on a team's own trigger and on what each applicable legal regime makes mandatory. Anthropic's claude-for-legal privacy-legal plugin has Claude look at both: it checks the house trigger, then researches each regime's mandatory-assessment triggers, with citations to primary sources and a check that those sources are still current. This instruction sits in the plugin's `pia-generation` skill.